**Team or Enterprise: which account tier does a clinic need for Claude for Law School Clinics to protect client confidentiality?**

The plugin's README, in Anthropic's claude-for-legal repository, doesn't pick one. It lists the account tier, Team vs. Enterprise, as an open question with respect to client confidentiality, and it leaves the decision to each clinic's IT and ethics review. The one related statement it makes is that Cowork's desktop architecture processes data locally; Claude Cowork is one of the products in which the plugin can be installed. A supervising professor should therefore take the tier question to the clinic's own IT and ethics reviewers.